**Which AI model is behind Asana's AI Teammates?**

Asana AI Teammates launched on Claude Opus 4.6 together with Claude Managed Agents, both from Anthropic. An AI Teammate is an agent that takes on work inside Asana alongside the people on a team. Shortly after the launch, Anthropic published a Q&A with Arnab Bose, Chief Product Officer at Asana. The conversation had two subjects: what Bose thinks about collaborative agents, and why Asana picked Claude as the model layer for the product. In it he also explained that AI Teammates has a multi-agent architecture and that different Claude models run in its subagents.